On a tool definition in the Claude API, the `input_examples` property holds an array of example input objects that show Claude how to use the tool. The property is optional, so a definition may omit it. When it is present, every object in the array has to be valid according to the `input_schema` of that same tool, which is the JSON Schema describing its parameters. User-defined tools accept the property. Among Anthropic-schema client tools, which are declared by a date-versioned `type`, only some do.